**Q: If one of our tool credentials is missing a permission during On-Call Kit setup, my understanding is that this gets written down as a gap instead of being hidden. Correct?**

Yes, that is how the fictional web-shop example in Anthropic's oncall-kit repository shows it. In Phase 0, called Discover, the channel's connections are probed and the output is `STACK.md`, the generated file that maps capabilities such as the pager or the log store to the tools the channel has connected. The example's channel had four connections. Its pager credential could read incidents but got a 403 when listing services, and that failure was recorded as a gap rather than papered over.